`matters/_log.yaml` is the file that every inbound triage in the litigation-legal plugin (Anthropic's anthropics/claude-for-legal repository) cross-checks for related matters. A matter counts as related when it involves the same counterparty or an overlapping subject. If such a matter exists, the triage of the incoming correspondence flags it and offers to add the item as a related_matter entry.